**Q: Which part of Claude is meant for which people at a finance firm?**

A: Anthropic's guide "Claude for the financial industry" sorts Claude into three pillars by audience.

Chat is for every knowledge worker, and its listed uses are policy and memo drafting, research synthesis, and email and client communications.

Cowork is for business operators and analysts. Claude does multi-step work with humans in the loop, such as deal room prep, KYC and onboarding, and portfolio and ops reviews.

Code is for engineers and quants, covering legacy COBOL and Java migration, quant notebooks and models, and test and review automation.